"Update" appears on a custom widget in Claude for iOS (beta on Pro, Max, and Ultra) when a new version can't install by itself. That happens in two cases: the version needs more access, or it changes a widget that gets its content from a scheduled task or a chat. Tap "Update" on the widget, then tap "Allow" or "Update" in the Claude app. Otherwise, new versions usually install on their own.